After prototyping a property-listing writer against the Claude API, a real estate startup moves it to Amazon Bedrock. The developer copies the model name `claude-sonnet-4-6` into the new configuration and stops to wonder whether Bedrock uses the same string.

It does not. Amazon Bedrock serves Claude Sonnet 4.6 on the `bedrock-runtime` endpoint, which covers the InvokeModel and Converse APIs, and that endpoint uses Bedrock-style model IDs. The value to configure is:

```
global.anthropic.claude-sonnet-4-6
```

The plain `claude-sonnet-4-6` ID belongs to the Claude API, Microsoft Foundry, Claude Platform on AWS and both Claude Models on Google Cloud offerings. Because two platforms have Amazon in their names, the developer should confirm which one the deployment targets: Claude Platform on AWS takes the plain ID, while InvokeModel or Converse calls on `bedrock-runtime` take the longer one.